**The link looks healthy, but billing is refused**

Start with your authentication setting. An app in Claude Platform OAuth linked billing (beta) that has operator-only authentication turned off can bill a customer only with that customer's access token, refreshed beforehand if expired. The app's operator service account isn't enough. When the request has no fault, the cause may be visible only to Anthropic, so pass the ID of a refused request to Anthropic support or your account team, if you have one. Both cases combine a **Linked** customer with `403 user_profile_not_billable` from the Claude API.